GDPR and EU AI Act compliance were handled at the provider level when Qonto accessed Claude through Amazon Bedrock for the AI agents in its app. Compliance mattered in choosing a provider because Qonto is a financial institution and needs compliant providers. "Security is the foundational layer, and then it's about performance," was how the priority was put in Anthropic's case study by Sophie Cornay, the Business Unit Manager of Qonto's AI Lab.